Once in a while, a university IT developer's bulk job logs a `409` while it updates Claude's configuration across department Slack channels. The same payload is valid everywhere else, and the failures appear when colleagues are editing too.

In the Claude Tag API (beta, Claude Enterprise organizations only), `409` is a conflict error. The API can return it when another change is made while a settings request runs. It usually means that the API stored no setting from the request.

"Usually" isn't "always", so the job shouldn't assume either outcome. A `GET` request for the channel returns its stored values by default, because `include_inherited` is `false` unless set. The job can compare those values with what it intended, take the other change into account, and send its `settings` object again if they differ.